When a case passes to the next semester's student in a law school clinic, a written communication history lets that student read what the client has already answered instead of asking again. The same history also counts toward the complete client file that such clinics are obliged to maintain. Both points, labeled continuity at handoff and file retention, are reasons given by the `/client-comms-log` skill in Anthropic's legal-clinic plugin (GitHub repository anthropics/claude-for-legal) for keeping the log.